A platform team compares runtimes for agent sandboxes and finds that its Kubernetes nodes support gVisor. For self-hosted Claude Managed Agents, that settles the choice: Anthropic's recommendation is a sandboxed runtime, gVisor or Kata, which separates agents' commands from the node's kernel. A second team has nodes that support neither. It can still run sandboxes, but agent commands will then share the node's kernel, and a kernel flaw could hand an agent the node and all of its pods. The runtime for that second case is `runc`, the standard container runtime.